Before opening a long draft, a biostatistician would like a quick look at the number of subjects and the main outcome being measured.

The Protocol Completion Menu of the clinical-trial-protocol skill, in Anthropic's anthropics/healthcare GitHub repository, gives him that view. This menu appears after Step 4 completes successfully, and its top part follows a fixed template:

```
✅ PROTOCOL COMPLETE: Protocol Draft Generated

Protocol Details:
  • Study Design: [Design from metadata]
  • Sample Size: [N subjects from metadata]
  • Primary Endpoint: [Endpoint from metadata]
  • Study Duration: [Duration from metadata]

Protocol file: waypoints/02_protocol_draft.md
File size: [Size in KB]
```

The study design, sample size, primary endpoint and study duration are all taken from the saved metadata. The menu also names the draft file and gives its size in KB. The skill states that its protocol is preliminary and does not substitute for professional biostatistician review.